**`url_sources` on the `web_fetch` override**

`url_sources` is an optional object, or null, on the Managed Agents `web_fetch` tool override inside the `configs` of `agent_toolset_20260401`. It controls which sources contribute URLs that the tool may fetch. If you omit it, every source is allowed. One of its members is `client_tool_results`, which covers URLs from custom tools' results. It is part of the Claude API's beta Create Agent endpoint (`POST /v1/agents`, header `anthropic-beta: managed-agents-2026-04-01`).

```json
{"name": "web_fetch", "url_sources": {"client_tool_results": "none"}}
```